**Q: We already have people prompting Claude by hand. Has Brainlabs set up anything where Claude starts work on its own when a project moves along?**

It has. Anthropic's case study describes the media agency Brainlabs as one of the early customers running Managed Agents inside Notion, in a setup that triggers Claude when work changes state. CTO Ben Vincent explained the mechanism: "We use actions. We get them to look at the Notion boards, and when something is happening it fires off to Claude." This was the newest addition on top of its Claude Cowork deployment and skills library. At the time of the case study, the team was also evaluating the Claude Agent SDK for more complex server-side agents that would sit alongside the Notion-hosted ones.